**What's the point of these "beta headers" I keep seeing mentioned for the Claude API? They look like version strings to me.**

They are how you get early access. On Claude Platform, a beta header lets you use experimental features and new model capabilities ahead of the point when they join the standard API. Claude Managed Agents is a concrete case: its agent toolset, the built-in tools such as `bash`, `grep` and `edit` that Claude can use autonomously within a session, is in beta on every model and requires the header `managed-agents-2026-04-01`. When a feature lists a required beta header, that value is what you need to send in order to use it.